**The MCP owner just decided to introspect tokens. What do I add to a realm that's already built?**

*Keycloak, self-hosted Claude Managed Agents, four scopes.*

One client and four mappers. Add a second client to the realm for introspection, with **Client authentication** on and **Standard Token Exchange** off. Then visit each of the four client scopes and add another **Audience** mapper that selects the new client in **Included Client Audience**.

Keep the existing mapper in each scope, the one with the MCP server's URL in **Included Custom Audience**. Future scopes need both mappers.

Introspection also affects how fast an agent stops. After you disable its user, an issued token can work for 5 more minutes, unless the MCP server introspects it each time.